Getting new products to market faster, making better decisions through better data analysis, and raising employee satisfaction by removing tedious work all count as returns on AI, in Anthropic's view. Anthropic labels them strategic benefits and ranks them as equally important to financial impact. The claim appears in the advice on building a return-on-investment (ROI) framework in its Enterprise AI Transformation Guide.